**The Features row in `/status` and missing MCP skills**

The **Features** row in Claude Code's `/status` output can name a variable such as `DISABLE_TELEMETRY`. When skills from Model Context Protocol (MCP) servers are missing and this row appears, unset the named variable so that feature flag fetching turns on, and then restart Claude Code. The general checks for missing MCP skills are the supported setups, the approval, and the log produced by this command:

```
claude --debug=mcp
```